Lower API load, fast responses, and users who never have to think about where data came from were the benefits Jamf's Nick Benyo attached to one routing rule: send historical or aggregated requests to the data warehouse first, and contact live sources only for real-time needs. He told Anthropic that a skill shouldn't have to know whether to hit a live API or a warehouse. The mechanism Jamf was looking at for such guardrails was the Claude Cowork plugin, a set of related skills and configurations shipped as one unit, which can set rules through its included MCPs and its skills' logic.